**Switching providers without touching developer setups**

Moving Claude Code traffic to another region, swapping the model provider, or reordering failover can all be done without developers reconfiguring or even noticing. This works when clients keep sending the Anthropic Messages API to one intermediate service that handles the per-provider translation and the failover among providers (called upstreams). Claude apps gateway, which the organization hosts itself, is that service.